Nobody at the museum audio-guide startup could remember who their contact at Anthropic was. The colleague who handled that relationship had gone on leave, and an AWS account still refused to link in the Verification Portal. The remaining engineer assumed the problem would sit until the colleague returned.

There is a second route. For problems with linked cloud accounts on Claude Platform, Anthropic support is an alternative to the Anthropic account team, and either can be contacted. Support is reached through this page:

https://support.claude.com/en/articles/9015913-how-to-get-support

The same address applies when the account in question is a Google Cloud project or an Azure subscription. Whichever route the engineer picks, the request should state the organization's name, the cloud account's ID, and the exact message received. He gathered those three things and went through the support page that afternoon.